Someone prototyping a code-review bot in PHP goes straight to starting a run and discovers there is nothing to point it at. The call asks which agent to use, and she has never made one.

In Claude Managed Agents (beta), a session, meaning a single run, needs an agent that already exists. The agent is the object holding the model, system prompt and tools, so creating it is the required first step with the Anthropic PHP SDK:

```php
// 1. Setup, done once
$agent = $client->beta->agents->create(
    name: 'Coding Assistant',
    model: 'claude-opus-5-6',
    system: 'You are a helpful coding assistant.',
);

// 2. Each review
$session = $client->beta->sessions->create(
    agent: $agent->id,
    environmentID: $environment->id,
    title: 'Review session',
);
```

`$environment` is an environment created beforehand with `$client->beta->environments->create`. Because agents persist, she stores the agent ID and repeats only the second step for later reviews.